# How Claude Tag recognizes a command

Most messages that @-mention Claude in Claude Tag start a normal turn, in which Claude reads the request and works on it. A small set of messages is handled differently. When `@Claude` is followed immediately by one of a few exact words beginning with `!`, Claude matches the message against that word and carries out a fixed action. These messages are called commands.

The fixed actions cover the housekeeping of working with Claude in channels and threads. With commands, a user can view the command list, get a link to a channel's settings page, restart a session that is stuck or holding the wrong context, check whether Claude is still working in a thread or channel, mute or unmute a thread, switch fast mode on or off, send feedback, list a channel's routines, and fork a thread's conversation into a new thread, either in the same channel or in another one.

The commands fall into two groups according to what may follow them.

Six commands must stand alone: `!help`, `!configure`, `!restart`, `!status`, `!mute`, and `!unmute`. Any extra word turns the message into an ordinary prompt.

```text
@Claude !restart
@Claude !restart and look at the logs again
```

The first line restarts the session. The second line is a normal request, because words follow `!restart`.

The other four commands take input:

| Command | What may follow it |
|---|---|
| `!fast` | nothing, `on`, or `off` |
| `!feedback` | text |
| `!fork` | text |
| `!scheduled` | a channel mention or ID |

Availability varies: a command can be enabled in some workspaces and not in others.